**My compaction step fails before it even generates**

*I edit old turns in a Claude Sonnet 5.6 conversation, then measure the result with `count_tokens`. I figured counting skips validation of thinking blocks.*

Don't rely on that. The Claude API's `count_tokens` endpoint can return the same 400 as the history-editing check: ``Invalid `signature` in `thinking` block. The block is bound to a different conversation.`` It signals that the system prompt, tool list or an earlier message changed after a thinking block in your payload was produced.

Handle it around your counting call just as you would around generation. Resending the identical body won't clear it, so the request has to change, and the code that edits history needs fixing.